Four configuration errors in a TRES Finance rollup rule are caught at creation time: wrong date order, an identifier on the wrong direction, mutually exclusive prefixes, and a bad `cutoffTime`. The create mutation sends them back as blocking `validationIssues`. A start date chosen to clear a locked period is not an error at all but a good use, and the end date should stay open. Because the mutation handles this enforcement, tres-rollup-review, a skill in the TRES Finance plugin for Claude Code, includes no config-validation check of its own.